A university hackathon has ended, and the organizer wants a cleanup script to shut down the area each student team used while keeping the history for a spending report.

Archiving a workspace on Claude Platform does that. A workspace is a separate unit of API usage inside an organization; archiving deactivates it and retains its historical data for reporting. With the Anthropic Python SDK and an Admin API key in `ANTHROPIC_API_KEY`, the organizer passes each team's workspace ID to the Admin API:

```python
import anthropic

client = anthropic.Anthropic()

workspace = client.organization.workspaces.archive("wrkspc_01JwQvzr7rXLA5AGx3HKfFUJ")

print(f"id: {workspace.id}")
print(f"archived_at: {workspace.archived_at}")
```

The response includes `id` and `archived_at`, which the script can log. Archiving can't be undone, and within seconds it archives every Developer API key created for that workspace, so the ID list should be checked before the run.